**Did safety actually factor into why Qualified Health picked Claude, or was it purely about accuracy scores?**

Both mattered, according to Justin Norden, MD, co-founder of Qualified Health, a healthcare AI platform that finds patients who qualify for evidence-based treatment. The company built its platform with Claude Sonnet 4.5 after a structured evaluation of multiple models, and Norden cited precision and reliability. He also named safety directly: "Safety is non-negotiable in healthcare," he said. He described Anthropic as "a clear leader in building models with strong safety foundations" and called that an important factor in Qualified Health's decision-making. The assessment is Norden's own, as quoted in Anthropic's customer story about Qualified Health and the University of Texas System.